**Specific prompts for Claude**

Being specific is a prompting technique taught in Claude Academy's Claude with Amazon Bedrock course, which ranks it among the most effective ways to improve results from Claude. A specific prompt does not leave every choice to the model's interpretation. It supplies clear guidelines or steps, and these direct Claude toward the kind of output that the person writing the prompt is looking for.